The migration checklist for a dental-supply ordering bot has one line: change the model name. The bot has Claude compute reorder quantities in a sandbox that runs only Python, and the developer expects the rest of the request to carry over.

A second line belongs on that checklist. The sandbox is Claude Platform's code execution tool, and the Python-only version is the older `code_execution_20250522`. Older tool versions aren't guaranteed to stay compatible with newer models. When adopting a new model, the developer should check which tool versions are supported and prefer the newest one the integration can handle.

An upgrade path exists from `code_execution_20250522` to the latest version. The current versions are `code_execution_20250825`, `code_execution_20260120` and `code_execution_20260521`; every supported model accepts all three, and even the earliest offers Bash commands and file operations.